**Q: Messages API vs. Claude Managed Agents: what's each one for?**

The Messages API is Anthropic's primary surface. Use it for single requests, streaming chat, tool use, batch processing, prompt caching and structured outputs, and for agent loops that you write yourself.

Claude Managed Agents, currently in beta, is hosted by Anthropic. It gives you stateful agents that are managed on the server, with tool execution that Anthropic hosts, agent configurations that persist, and a sandbox for each session.

A chat interface that streams replies, or an offline batch job, fits the Messages API. An agent whose state and tool execution you want Anthropic to run fits Managed Agents. The `claude-api` Agent Skill documents both surfaces.